**Helpers that nobody created**

While testing a climbing gym's membership assistant, a developer notices it handing tasks to helper agents that the team never saved anywhere. The agent's definition in Claude Managed Agents (beta) contains only this multiagent setting:

```json
{
  "multiagent": { "type": "multiagent_20261001" }
}
```

The defaults explain the helpers. With `multiagent_20261001`, both `subagents` (the agent delegates tasks itself) and `workflows` (the agent writes a program that runs many agents) start out enabled. Each of the two also has an `inline_agents` setting, likewise enabled by default. An inline agent is an unsaved agent that the session's agent, or a workflow, defines when handing out work.

The two switches are separate: `subagents.inline_agents` governs delegation, and `workflows.inline_agents` governs workflows. These defaults belong to a type that Amazon Bedrock does not offer; Bedrock takes only `coordinator`.